`COOKBOOK_DOCS` is the setting that points the knowledge-wiki quickstart (anthropics/claude-quickstarts) at a user's own documents. It takes a folder of provenance-stamped `.txt` files. For other formats, `kw.normalize_any` converts PDFs, Word, Excel, PowerPoint and email to text. The README warns that Office files from a counterparty are untrusted input. They should be converted in a container, or on a machine the user doesn't mind exposing to a malformed file, or turned into text first with a tool the user trusts.